**I've got `$message` back from Claude in PHP. How do I pull out the actual words without crashing if there's no text in it?**

Search `$message->content` for a text block and read it with PHP's null-safe operator. In the Anthropic PHP SDK, the text of a reply from `$client->messages->create(...)` sits in a block of type `\Anthropic\Messages\TextBlock`, whose `text` property holds the string.

```php
$message = $client->messages->create(
    maxTokens: 1024,
    messages: [['role' => 'user', 'content' => 'Hello, Claude']],
    model: Model::CLAUDE_OPUS_5_6,
);

$textBlock = array_find($message->content, static fn ($block): bool => $block instanceof \Anthropic\Messages\TextBlock);
echo $textBlock?->text;
```

The `instanceof` test selects the block by type, and `?->` keeps the `echo` from failing when no text block was found.